**Who clears a harness mismatch**

After the eval harness for a Claude-powered app changes, a new hash has to be recorded before runs can continue. In `/claude-api hillclimb` that step is reserved for the user, who first reviews the diff. A round running without supervision leaves the step alone and waits, because the stop exists so that a person sees the edit. The runner flag that stores the hash for future comparisons is `--approve-harness`.